**Tracking cost, time and version of plugin eval runs**

Teams archiving plugin eval results often want to know what a suite cost, how long it took and which Claude Code release executed it. The `claude plugin eval` JSON answers each question. The Claude Code version is in `claudeVersion`, and wall-clock seconds are in `durationSeconds`. A list-price estimate that counts the judge model's calls as well is in `costUsd`.